One year separates the release of Claude Haiku 4.5, on October 15, 2025, from the earliest point at which Anthropic may retire it. The commitment reads "not sooner than October 15, 2026", which makes that date a lower bound for anyone scheduling a move to Claude Haiku 5.5. Claude Haiku 4.5 remains available, while Claude Haiku 5.5 is the current Haiku model. The lifecycle status that labels Claude Haiku 4.5's position is Active (legacy).